Autocomplete picked the wrong recipient, and a support rep at a patch-management vendor sent one client's Anthropic link to another client. The rep generates a replacement and assumes that the first one is now dead.

It isn't. The link is a Verification Portal enrollment link for a Claude Platform user profile, the record that identifies one end customer. Each call to `POST /v1/user_profiles/{id}/action_urls` returns a fresh link, but creating a new link doesn't cancel earlier ones. The misdirected link keeps working until its `expires_at` time, about an hour after it was created.

During that window, anyone who has the link can use it, and it can be opened more than once. The vendor should therefore give each link only to the end customer it was made for, and check the recipient before sending.